What can you consult about Anthropic's calls to a bucket that you own? On Claude Platform, the Compliance API Activity Feed won't answer, because Access Transparency has no record at present for data in customer-owned storage, and an empty `anthropic_access` result is uninformative about it. The separate record lives in your AWS account: AWS CloudTrail.